**How can I tell which of a role's permissions are about the org itself and not about a connector?**

Check the `type` inside each permission's `resource` object. In a response from the Claude API's List RBAC Role Permissions endpoint, which only Claude Enterprise organizations can use, a permission that applies to an organization has `"type": "organization"` and an `organization_id` holding that organization's UUID:

```json
{
  "organization_id": "3c4f5e6d-7a8b-49c0-9d1e-2f3a4b5c6d7e",
  "type": "organization"
}
```

The `resource` field is a tagged union, meaning `type` decides which identifier fields appear. The other kinds are `connector_tool`, `connector_scope`, `connector` and `all_connectors`. Branch on `resource.type` before reading `organization_id`.